Six months in, a timber exporter's cloud team is renaming and consolidating storage, and the bucket behind the internal customs-form drafter is on the list to be replaced.

That bucket needs different handling if a workspace with Enterprise Frontier Safeguards (EFS), in beta on Claude Models on Google Cloud (Anthropic managed), uses it. From the moment a workspace uses a Cloud Storage bucket, the bucket is tied to that organization and its storage destination can't be deleted. Treat the tie as permanent, and ask the Anthropic account team first about any move to another bucket.

The account team is also the first stop in two setup situations. If the Claude Console refuses your bucket, contact them before connecting another. If **Safety Case and Transcript storage** isn't shown, contact them before saving.